Which M3 calls answer, which company and division the signed-in user belongs to, which facilities and warehouses are the plant, how cost is recorded, what unit operation times use, and which system is authoritative: these answers read differently from the NetSuite sample in Claude for Manufacturing's ERP scope section. They appear as the lines Calls, Company / division, Facilities and Warehouses, Cost fields, Operation time unit and Source of truth, used when the plant's ERP is Infor M3.